`tool_choice: "required"` combined with a single tool was, according to SEP-1577 (created 2025-09-30), the most common workaround for getting output that conforms to a schema. The setting guarantees a tool call whose inputs match the tool's input schema. SEP-1577 enabled this workaround for Model Context Protocol (MCP) sampling, where servers request model output from clients, through the `tools` and `toolChoice` parameters, whose `mode` accepts `"required"`. Tool inputs must be an object with properties, so the outputs need at least a name, which interacts with the prompting strategy.